Deniz has one carefully configured `reqwest::Client` that his whole backend shares, and he would like requests to Claude to use it too. In Anthropic's Rust SDK, the `anthropic` crate (public beta), the `reqwest-0_13` Cargo feature is made for this. It lets him pass his own `reqwest::Client`, or configure the default HTTP client with reqwest 0.13's own types.

```sh
cargo add anthropic --features reqwest-0_13
```

A similarly named feature does a different job. `reqwest` provides the default HTTP client itself, without TLS, and each TLS feature (`rustls`, `rustls-no-provider`, `native-tls`) enables it. Because `rustls` is a default, most projects have it already. A team that builds the crate without `reqwest` has no default HTTP client and must provide its own through the crate's `transport` module.